**Core Maintainer approval of stage moves in SEP-3392**

SEP-3392 (Extension Lifecycle, created 2026-09-25) divides the work of moving a Model Context Protocol (MCP) extension's specification into a stage directory such as `specification/beta/` or `specification/stable/`. The Extension Maintainers of the repository carry out the move, and a Core Maintainer must approve it. The approval exists because moving a directory takes only write access, whereas renaming a repository takes administrator access.